A site reliability engineer, Karim, notices that a service account belongs to the organization's default workspace although nobody added it there explicitly. He wants to give it a specific role in that workspace and reaches for the usual role-change call.

That call, the Claude API's Update Service Account Workspace Member endpoint (`POST /v1/organizations/workspaces/{workspace_id}/service_accounts/{service_account_id}`), can update explicit memberships only. The membership Karim sees is the implicit default-workspace membership, so the update endpoint is the wrong tool for it.

To set a role in this case, he adds the service account to the workspace explicitly:

```
POST /workspaces/{workspace_id}/service_accounts
```

For accounts that were added explicitly, the update endpoint is the way to change `workspace_role`, using an OAuth access token with the `org:admin` scope.